Every permission mode in Claude Code is subject to the same limit on file edits once a particular setting is set. No mode is exempt: Write, Edit, and NotebookEdit each refuse a path that lies outside the working directories. The limit concerns those three tools and does not extend to hooks, shell commands, or MCP tools. The setting with this all-modes behavior is:

```
permissions.blockWritesOutsideWorkingDirectories
```